**Choosing a skill in the Shopify Customer Support by Chatway plugin**

The Shopify Customer Support by Chatway plugin, from the Claude marketplace, divides its work among skills. This guide matches five common needs to the skill that the plugin's listing describes for each.

**A channel has to be added to the inbox.** Use `chatway-connect-channels`. It connects WhatsApp Business, Facebook Messenger, Instagram and email to a Chatway inbox. It also checks which channels are already connected and explains what each one requires.

**You want notice of things as they happen.** The fit is `chatway-real-time-events`, which subscribes to Chatway MCP Events and handles the incoming event callbacks. Examples of such events are new conversations, visitor messages, assignments, resolutions and human handoff requests.

**Background on a customer is needed before anyone responds.** Pick `chatway-customer-context`. It covers the customer's history, previous issues and past interactions in Chatway, and it is the one to use for requests about customer history, repeat issues, account context or a handoff brief.

**A live chat or support ticket needs an answer.** That job belongs to `chatway-ai-reply-assistant`, which drafts and sends replies based on conversation history and your Chatway knowledge base. It also serves when the request is to prepare reply drafts.

**Shoppers are stuck before buying.** Turn to `chatway-shopify-pre-purchase`. It finds unresolved Shopify pre-purchase questions about Shop Pay, discount codes and product variants such as unavailable sizes, groups them by what is blocking the customer, and drafts follow-ups.